Denise manages a veterinary clinic's front desk and has a settled way of writing appointment follow-up messages. She would like Claude to reuse it every time, but she has never written a line of code and figures file formats are beyond her.

Claude Skills, which store an approach so Claude applies it whenever the task matches, don't require technical skill to create. Denise picks a well-suited task, here her follow-up messages, and describes it to Claude, asking it to turn that description into a skill. Claude builds and structures the result into a properly formatted skill file.

People who prefer to do it themselves can also write their own custom skills. Either way, Skills need Code execution and file creation turned on and are available on Free, Pro, Max, Ultra, Team and Enterprise plans.